**Q: My Managed Agents agent tried to save a file straight into `/mnt/memory/` and the write failed. The store is read-write, so why?**

The sandbox mounts the parent directory `/mnt/memory/` read-only. In Claude Managed Agents, only the attached memory store's own mount path accepts writes, for example `/mnt/memory/demo-memory/` for a read-write store named "Demo Memory". Any other path under `/mnt/memory/` fails. The agent reads and writes the store with the standard agent toolset, the same file tools it uses elsewhere. Writes under the mount path are persisted to the store and stay in sync across sessions that share it. Memory stores are in beta, and on self-hosted sandboxes changes reach the store only when the worker syncs.